The spreadsheet that tracks workspaces for a moving company's quote estimator has a single column headed "ID". A developer plans to feed that column into every blank of the encryption key policy he is writing for Claude Platform on AWS.

He needs two columns. A policy for a customer-managed encryption key (CMEK) identifies a workspace in two ways, and each identifier has its own place.

The compartment ID, returned as `compartment_id` by the Get Workspace endpoint, replaces `<COMPARTMENT_UUID>` in the encryption context condition:

```json
"kms:EncryptionContext:anthropic:compartment_uuid": ["<COMPARTMENT_UUID>"]
```

The workspace ID, recognizable by its `wrkspc_` prefix, replaces `<WORKSPACE_ID>` in a full workspace ARN, which is used when `aws:SourceArn` lists specific workspaces:

```text
arn:aws:aws-external-anthropic:<REGION>:<AWS_ACCOUNT_ID>:workspace/<WORKSPACE_ID>
```

A quick review check follows from this: whatever comes after `workspace/` in a full ARN should start with `wrkspc_`. A compartment ID has no place there.